**Q: After I edit the agent's YAML in the claude-quickstarts Sentry × Claude Managed Agents example, re-running the setup script should be enough to get the deployment onto the new version, right?**

Right. To change the agent in the claude-quickstarts Sentry example, edit its YAML in `agents/sentry-triage/` and run the setup script again:

```
./agents/setup.sh
```

Re-running `./agents/setup.sh` applies the change and also re-pins the deployment to the new agent version, so the deployment points at the agent you just edited. The same procedure covers a model change, since `model` is set in `agents/sentry-triage/agent.yaml`. Don't look for `update_agent.py` from the old claude-cookbooks version; it was removed when the example moved to anthropics/claude-quickstarts.